**Cutting off network and process activity faster than a pause does**

If every second counts after pausing an agent on a self-hosted Claude Managed Agents server, consider what lingers. Credentials can keep flowing through the egress gateway for 1 minute, with connections held for 2. A Git transfer via the server may need about 10 seconds to end. Processes in the background last as long as the session's container or pod, and with a worker outside either one they can continue after the worker ends. The remedy in each case is to stop the sandbox.